"The new model keeps losing, but its answers read fine to me," says a developer migrating a Claude-powered real-estate listing rewriter. His test compares each output with a saved reference answer, and those references were generated by the model currently in production.

The scoring method explains the result. When an eval's expected outputs, often called gold, come from one of the models under comparison, reference-match scoring rewards imitating that model. The risk applies especially to the incumbent model in a migration.

The guidance for evals of Claude apps offers two remedies. One is to change the grading: use a rubric, which scores each output against stated criteria, or a pairwise judge, which compares two outputs with each other. The other is to have a person verify a sample of the expected outputs first, before reference matching is relied on.